In the Anthropic C# SDK, `Budget` sets a spending cap on a Claude Managed Agents (beta) session. It is a property of the request passed to `client.Beta.Sessions.Create`, and that call is the only opportunity to supply one: a budget can't be added once the session exists. The cap sits in `MaxListCost`, with `Amount` written as a string of cents.

```csharp
var session = await client.Beta.Sessions.Create(new()
{
    Agent = agent.ID,
    EnvironmentID = environment.ID,
    Budget = new() { MaxListCost = new() { Amount = "2500", Currency = "USD" } }, // $25.00
});
```